Helen administers the gateway through which her company's engineers use Claude Code. After an update she spots an unfamiliar header in the traffic, although nobody on her team changed any configuration, and she wants to know where it came from.

The header is `x-claude-code-managed-settings-checksum`, which Claude Code 2.1.327 added to the gateway hint headers. It is sent where managed settings set this value:

```
CLAUDE_CODE_GATEWAY_HINT_HEADERS=1
```

That condition includes deployments where managed settings already had the value. If Helen's managed settings set it earlier, moving to 2.1.327 was enough for the new header to start arriving, with no further edit from her team.